Deciding whether to repeat a failed call to the Zoom REST API, such as a request to create a meeting, depends on the status code that came back. A `429` or a `5xx` response calls for another attempt, spaced with jitter (a randomized delay). A `4xx` business error should not be resent blindly. This split is the first of four failure-handling minimums in "Automatic Skill Chaining: REST API + Webhooks", a guide in the Zoom plugin for Claude in anthropics/knowledge-work-plugins.